Two teams at a craft brewery link Claude to internal services. The inventory team deployed on Kubernetes with Helm and has never thought about certificates. The taproom team used Docker Compose on a single host, and about three months after installation its requests began to fail.

The difference is the server certificate of a Claude Enterprise MCP tunnel, which identifies your proxy to Anthropic. When the tunnel stack's setup component creates it, the certificate lasts 90 days, and requests fail when it expires.

Who arranges renewal depends on the deployment method:

- **Helm:** the chart schedules renewal.
- **Docker Compose:** you schedule renewal yourself.

The taproom team therefore needs to set up its own renewal schedule, timed to run inside the 90-day lifetime. With your own certificates in place of ones from the setup component, the upkeep differs.